**Q: I'm fairly new to all this. How much do I need to know before starting Claude Academy's course on building an MCP server?**

Two things are expected. You should be able to read Python, and you should have called an HTTP API before. Those are the prerequisites for the course at academy.claude.com/courses/build-an-mcp-server, which teaches you to build an MCP (Model Context Protocol) server that connects Claude to an existing API. Note that the Python requirement is about reading the language, and the course has nothing for you to download or run. If you have never called an HTTP API, you don't yet meet the second prerequisite.